**I assume the employment-legal `expansion-update` skill reads files from my Claude plugin config folder, with a separate YAML file for the country's tracker. Is that right?**

Yes. The `expansion-update` skill, part of the employment-legal plugin in Anthropic's claude-for-legal repository, tells Claude to start with two files in the same folder. First it loads the plugin configuration:

```
~/.claude/plugins/config/claude-for-legal/employment-legal/CLAUDE.md
```

Then it identifies the tracker for the country whose international expansion you are updating:

```
~/.claude/plugins/config/claude-for-legal/employment-legal/expansion-[slug].yaml
```

Here `[slug]` is the placeholder part of the file name that distinguishes one expansion tracker from another. The order matters in the instructions: loading `CLAUDE.md` is step 1 and identifying the tracker file is step 2, and only after those does Claude read the tracker and show its current state.